Picture a Claude Enterprise member who is halfway through signing in to Claude Code at the moment an administrator signs them out. That sign-in may still succeed, either while the request runs or as much as 5 minutes later. App sign-ins of this kind show up in neither the Activity Feed nor the audit log export, so the remedy is to wait 5 minutes and repeat the request. When one of those logs does list a later sign-in, treat it as the cue to repeat the Admin API's beta call, `POST /v1/organizations/users/{user_id}/sign_out`.